A sales operations analyst has been asked to pull call conversations, deals and team lists out of Zoom into an internal report, and she doesn't know which permissions to request for her app. The Zoom plugin for Claude, kept at `partner-built/zoom-plugin` in the anthropics/knowledge-work-plugins GitHub repository, includes a lookup table for this. Its OAuth skill has a reference file, `skills/oauth/references/classic-scopes.md`, that lists Zoom's classic OAuth scopes (named permissions an app requests), each with a short description and, in most cases, its associated APIs. The list is taken from https://developers.zoom.us/docs/integrations/oauth-scopes/.

She opens the Zoom IQ group, where the `iq_conversation`, `iq_deal`, `iq_playlist` and `iq_team` scopes appear alongside others such as `iq_account`, `iq_coaching` and `iq_comment`. Finding an API name there, for example List deals, shows her which scopes it falls under.